Inside a mapping application, Claude helps surveyors with layers, projections, elevation profiles and exports. The developer's router guesses which tools each message needs and rebuilds the tool list every turn, so the cache never survives.

That follows from how Claude API prompt caching works: modifying tool definitions invalidates the tools, system and messages caches. The fit here is `defer_loading` together with tool search. Deferred tools are left out of the system-prompt prefix. When Claude discovers one through tool search, its definition is appended inline in the conversation history as a `tool_reference` block, and the prefix stays untouched.

The developer can drop the router, keep a small set of everyday tools always loaded and cached with `cache_control`, and defer the specialist ones. Claude then discovers additional tools as the surveyor's work calls for them, while each turn keeps the same cache hit.